Even `'debug'`, the most verbose log level of the Anthropic TypeScript SDK, logs most HTTP bodies rather than all of them. Three kinds are left out: the bodies of file uploads and downloads, the bodies of error responses that the SDK retries, and the bodies of streamed responses. Streams have one exception, which is an event that the SDK can't parse.